An app will start failing after November 30, 2026 if it still asks Claude Opus 4.8 for fast mode and has not been changed. According to Anthropic's changelog, fast mode for that model ends on that date, and fast requests to it get an error back from then on. The affected requests are the ones that carry `speed: "fast"`, the setting for fast mode, and name the model `claude-opus-4-8`.